# Design note: timing context reductions around the prompt cache

Prompt caching on the Claude API reuses a request's unchanged prefix, so when an agent's history gets trimmed matters alongside how much is trimmed.

**Server-side baseline.** The Claude Cookbook's cost optimization guide of August 9, 2026, with Opus as its default model, measured a three-claim agent loop holding a ledger tool result of roughly 135K tokens. Against $1.7945 for unmanaged context, server-side compaction at its default 150K trigger cost $1.5114, a 16% saving. Tool use clearing at a 150K trigger cost $1.5722, a 12% saving. Each took the context from around 150K tokens down to around 15K. Both are beta features configured through `context_management.edits`, and in these runs a token threshold determined the moment of the edit.

**When the application should own the timing.** A client-side rolling buffer lets application code choose what survives and when, which is finer control than either server-side option offers. Where context editing substitutes a generic placeholder for a full tool result, client code can keep a one-line extract of a large result, leave small ones intact, and place the prune where it protects a cache prefix.

**The schedule.** Jagged compaction is the name for that timing. Large results are allowed to accumulate and are then removed all at once, for instance when one claim ends and the next begins. Between those passes the message array does not change by a single byte in its existing content. The price is one cold cache miss at each boundary prune, and cache reads recover afterward. In the same guide, pruning only at claim boundaries cost $1.2820, which was 29% below unmanaged.

**Constraint.** On Claude models that run a preserved thinking check, these client-side edits can cause the next request to be rejected. Use the server-side edits there, or drop the affected thinking blocks when pruning.